Why does `e.type`, copied from a Python example, not carry over to a Java catch block for the Claude API? The Java SDK delivers the API's error category through a method call, not a property. To learn whether a failure was labeled `"rate_limit_error"`, `"overloaded_error"` or something else, Java code calls `.errorType()` on the exception it caught.

```java
catch (RateLimitException e) {
    var kind = e.errorType();
}
```